# Comparing three ways to specify output in an Agent Skill

When an Agent Skill (instructions in `SKILL.md` that Claude reads once they become relevant) has to produce output of a certain form, the author can supply a template, at either of two levels of strictness, or supply examples. The template pattern means giving Claude the output format itself, such as a report with a title, executive summary, key findings and recommendations, and matching strictness to the need.

| | Strict template | Flexible template | Examples pattern |
|---|---|---|---|
| Fits | Strict requirements such as API responses or data formats | Cases where adaptation is useful | Output whose quality depends on seeing examples |
| Lead-in | "ALWAYS use this exact template structure" | "Here is a sensible default format, but use your best judgment based on the analysis" | An instruction to follow the examples |
| Body | Each section's expected content spelled out | Open placeholders | Input/output pairs |

The difference between the two templates shows most clearly in a single section. The strict version fixes what goes in it:

```markdown
## Key findings
- Finding 1 with supporting data
- Finding 2 with supporting data
- Finding 3 with supporting data
```

The flexible version leaves the decision to the analysis:

```markdown
## Key findings
[Adapt sections based on what you discover]
```

A flexible template also grants explicit permission to reshape the report, with a line like "Adjust sections as needed for the specific analysis type."

Examples work differently. The author writes input/output pairs just as in regular prompting, and these pairs communicate the wanted style and level of detail more clearly than a description alone can.